**Custom images for the forward proxy are pushed to our registry. Do I edit the `image:` lines in the Compose file to make the Claude Enterprise MCP tunnel use them?**

Change `.env` instead, because the Compose services read their images from variables there. Set `PROXY_IMAGE` for your build of `tunnel-gateway` and `TUNNEL_CLIENT_IMAGE` for your build of `tunnel-client`. Write each value as a repository followed by a digest:

```bash
PROXY_IMAGE=<repository>@<digest>
TUNNEL_CLIENT_IMAGE=<repository>@<digest>
```

Do this for each image that you built for the forward proxy. Then sign in to your registry on each host, which means repeating the sign-in if the Docker Compose deployment spans several hosts. A deployment with no images built for a forward proxy skips this step.